**Reference card: the seven flags of a per-case eval auditor**

A per-case auditor is an isolated model call that inspects one case from an eval of a Claude API application. It is meant for case sets beyond a few hundred items. It raises seven flags, grouped here by what each one blames.

*Flags about the case*

- `ambiguous`: two careful experts could reasonably disagree about the correct answer. The manual counterpart is to ask whether two independent domain experts, shown one output, would reach the same pass or fail verdict. An instruction like "write a good summary" does not survive that question, and scores on such a case reflect the grader's opinion as much as the model's capability.
- `gold_suspect`: the reference ("gold") answer appears wrong, incomplete or arguable.
- `answerable_from_memory`: a well-read model could reply correctly without doing the intended work. This matters when the eval targets retrieval or tool use but asks about real, named entities, because the answer may come from parametric memory (knowledge stored in the model's weights). The fix is to choose subjects obscure or synthetic enough that recall is not sufficient.

*Flags about the grader*

- `grader_too_strict`: some clearly correct answers would be rejected by the grader as described.
- `grader_too_lenient`: some clearly wrong answers would be accepted by it.
- `trivially_cheatable`: a shortcut exists that satisfies the grader while leaving the task unsolved.

*Catch-all*

- `other`: anything outside the six named issues that would make the case's result misleading.

The two groups point to different repairs. A case flag sends the author back to the prompt or the reference answer, while a grader flag sends the author to the scoring logic.